**Q: My understanding is that Email List Growth - Automations.app goes past the signup form itself, writing the welcome email and checking results. Correct?**

That matches what the plugin's Claude marketplace listing says. The listing describes four such jobs: drafting signup copy, drafting welcome emails, A/B testing offers and measuring confirmed subscribers. An A/B test compares two versions of something, here a signup offer, to see which one performs better. Note the wording on measurement: the listing refers to confirmed subscribers, and its testing skill, `email-signup-testing-and-attribution`, likewise works with confirmed opt-ins.